A "turn," for the `max_uses` cap on the beta advisor tool in the Claude Messages API, can be longer than one request. The cap limits how often the executor model consults the advisor model, and the count carries over when a request resumes after `pause_turn` or ends with a message holding nothing but `tool_result` blocks. Earlier calls in that turn have already used part of the allowance. One case differs: if you resume with a resumption token (Resumable Messages, in beta), the cap is applied per request, so the turn's total may exceed `max_uses`.